A help desk technician at a design agency gets a puzzling ticket. A tool that an employee added to Claude Desktop is refused in the Code tab, yet the same server works in Chat. Nothing is broken. By default, Claude Desktop checks servers from a user's `claude_desktop_config.json`, along with desktop extensions, against the organization's managed MCP lists, `allowedMcpServers` (permitted servers) and `deniedMcpServers` (blocked servers), in local Code tab sessions. It does not apply that check in Chat or Cowork. The behavior requires Claude Desktop v5.1231.0 or later, so the technician confirms the app version first.

One timing gap is worth knowing when the lists come from server-managed settings: a session that starts before Claude Desktop has fetched them can get servers that the lists block.